**When we ourselves end Enterprise Frontier Safeguards for a customer, does Anthropic still notify us? I figured notifications were only for decisions on Anthropic's side.**

Yes, ending it yourself is among the cases that produce a notification. On Claude Platform, Anthropic sends `user_profile.program_status_updated` to the webhook endpoint you subscribed when a customer's Enterprise Frontier Safeguards (EFS) status might have changed. Examples include Anthropic approving the customer, Anthropic withdrawing that approval, one of the customer's EFS features turning `inactive`, and your platform ending EFS for that customer.

Note the word "might": the event is a prompt to look, and it carries no status. Also, some actions of yours send nothing. Marking a customer moves them to `pending` without any event, so that change needs a scheduled check.